While a Claude Code session was open in one window, a technical writer named Yuki created a new skill on disk in another and edited an existing one. Back in the session she wanted both ready to use, and she was reluctant to restart in the middle of her work.

The Claude Code command `/reload-skills` fits this case. It re-scans the skill and command directories, so skills added or changed on disk during the session become available with no restart:

```
/reload-skills
```

Afterward the command reports how many skills are available and how many were added or removed. Yuki uses those numbers as a check: having created one new skill, she expects the report to show one added.